A research software engineer named Kenji has a second model set to advise his Claude Code session, but Claude Code says it is less capable than his main model and will not activate. He often delegates work to subagents and wonders whether the setting is now useless.

This is the advisor model, which must be at least as capable as the main model before Claude Code attaches it to that model's requests. Kenji has two ways to make it activate: choose a higher-ranked advisor, or switch to a lower-ranked main model.

He can also change nothing. Claude Code keeps the selection, and subagents whose model the advisor can advise keep using it. The cost to watch is that those subagents may use more tokens. His main model's requests still go without the advisor in that arrangement.